`claude_artifact_organization_pin_updated` is an activity type in the Compliance API activity feed, read with `GET /v1/compliance/activities`. It records that a Claude artifact was pinned, which makes members see it first among the organization's shared artifacts, or that the pin was taken off. Its `action` field is `pinned`, `unpinned` or `unspecified`. A pin makes no difference to who can open the artifact.